**How does Zoom Phone Smart Embed talk to the page it's embedded in, and what makes that connection reliable?**

It uses `window.postMessage`, the browser mechanism for passing messages between a page and an iframe. That is the starting point of the Smart Embed postMessage Bridge Pattern, an example in the phone skill of the partner-built Zoom plugin for Claude, kept in the anthropics/knowledge-work-plugins repository. According to the example, both events and control commands in Smart Embed travel this way. It names two things that reliability depends on: strict initialization order, and origin validation. In its code, validation means comparing each incoming message's origin with `https://applications.zoom.us`. On order, its notes say to call the APIs only after the iframe readiness callback.